**I assumed the RailCore plugin for Claude is only a server connection with no skills of its own. Correct?**

No, it includes both. The RailCore plugin, which gives live Indian Railways answers in Claude, connects to the RailCore server and also adds three skills. Each skill matches one part of a rail trip. The skill `plan-train-journey` is for planning a journey, `travel-day` is for the day of travel itself, and `track-my-trip` is for tracking a trip. So installing RailCore from the Claude marketplace gives Claude the connection to the RailCore server together with those three skills.